# Design note: a maintenance agent on Claude Managed Agents

A team wants an agent that works in its GitHub repository, draws on past sessions and spends within a limit. This note records four decisions and the Claude Cookbook recipe behind each.

**Skills come from the repository.** Mounting a GitHub repository in a session causes its root `.claude/skills` directory to be discovered at session start and injected into the agent. When a request matches a skill's description, the agent uses a read-then-follow protocol. The team therefore keeps its skills in that root directory and writes each description around the requests it should match. The July 2026 recipe "Skills: pick up a repo's .claude/skills automatically" also sets out layout and lifecycle rules.

**Memory is produced between sessions.** Following "Dreaming with a dynamic workflow" (November 2026), a Managed Agents dynamic workflow goes through finished sessions and condenses them into a wiki-style memory store. Future sessions mount the store read-only. The team schedules the workflow nightly with cron.

**Spending has an enforced cap.** Each session gets a list-cost budget, as in the July 2026 budgets recipe. The application follows `session.usage` events to see spend grow and catches the `budget_reached` pause. An operator can then change the cap through `sessions.update`, whether that means raising it, lowering it or removing it.

**Inference geography is set on the agent.** The July 2026 data residency recipe pins an agent to US-region inference with `model.inference_geo`, working with the workspace's `allowed_inference_geos` policy. If one session needs a different geography, `agent_with_overrides` changes it for that session alone.